Configuration files can change while a session is in progress. For enterprise security auditing of such changes, or for optionally blocking a settings change, the Claude Agent SDK for TypeScript provides a hook event that fires when it happens. The event was introduced in version 0.2.49 of the SDK under the name `ConfigChange`.